Four contributors to the Model Context Protocol (MCP) keep returning to the same topic, and no existing team covers it. Hannah, who has been organizing them through direct messages and a shared spreadsheet, wants the effort to have a recognized place in the project and isn't sure where to ask.

The MCP Contributor Discord, at discord.gg/modelcontextprotocol, has a channel for exactly this request. A new working group or interest group is proposed in `#wg-ig-group-creation`, so Hannah posts her proposal there.

On that server, each working group has a channel named `#<name>-wg` and each interest group has one named `#<name>-ig`. Scanning those names first lets Hannah confirm that no current group matches her topic. Responses on the Discord are best-effort, so a reply may not come right away.